Nonconformance is always against a requirement, so an NCR (nonconformance report) that names none leaves a gap in Claude for Manufacturing's corrective action workflow. Ranked candidate causes and an evidence appendix can still be produced, but they are labelled draft and kept out of the 8D report. The 8D, the customer pack and the diff are all blocked, and the user is referred back to ncr-writeup. The skill enforcing this block is root-cause-capa.